Marta runs IT for an architecture studio. An outside engineer has joined a project channel in Slack as a guest, and she wants to know which layer of configuration decides what Claude does while he is there.

The Anthropic Terraform provider (`anthropics/anthropic`, in public beta, so breaking changes are possible) answers this through the `anthropic_beta_claude_tag_slack_channel` data source, which reads a Slack channel set up for Claude Tag. Its `guest_policy` setting covers what Claude does in a channel while a Slack guest is in it. The read-only `sources.guest_policy` block names the settings level that value comes from, using six nested attributes: `default`, `slack_channel`, `slack_default`, `slack_grid_channel`, `slack_parent_channel` and `slack_workspace`.

She sets `include_inherited` to `true`, which takes the levels above the channel into account.

```hcl
data "anthropic_beta_claude_tag_slack_channel" "project" {
  find_one_by = {
    slack_workspace_id = "T0123ABCD"
    slack_channel_id   = "C0456EFGH"
  }
  include_inherited = true
}

output "guest_policy_source" {
  value = data.anthropic_beta_claude_tag_slack_channel.project.sources.guest_policy
}
```